A QA tester for a real-estate open-house app is writing test cases for the screen that shows many visitors at once. She asks what should happen on an iPhone's browser or on an inexpensive old laptop.

The Zoom Video SDK for Web offers a check for this, `isSupportMultipleVideos()`, called on the media stream after joining:

```javascript
const stream = client.getMediaStream();
const multipleVideosSupported = stream.isSupportMultipleVideos();
```

The Zoom plugin's reference says an app should degrade gracefully when the result is false, and it names mobile Safari and lower-end devices as the places where that happens. The check tells whether a gallery view is possible. The tester's plan should therefore include those devices and confirm that the app still behaves sensibly there, instead of assuming it can display several videos simultaneously.